Day AI's Connector for Claude includes three action and assistant tools: `create_action`, `get_assistant_actions` and `update_assistant`. Its tool list in the Claude marketplace also contains `open_sidebar`, `get_share_url` and `dismiss_objects`. The listing gives these tools by name only. Day AI is presented there as an AI-Native CRM (customer relationship management system), and the Connector gives Claude direct access to a user's richly-structured customer data.